**Is it safe to assume that anything in a `thinking` block is reasoning, and anything Claude says ahead of a tool call is `text`?**

That split doesn't hold on every model. In the Claude API, a remark that Claude makes before a tool call can arrive in one of two forms. It can be an ordinary `text` block, or, on some models, a progress update carried in a `thinking` block. A `thinking` block ahead of a call may therefore hold such an update.

If your application supports several Claude models and shows these remarks to users, handle both block types. Whichever form the remark takes, send the assistant message back whole, in its original order, when you return the tool result.